**Questions about failed Claude Code installs in Windows PowerShell**

*Is this a folder permission problem?* Rarely. On Windows, Claude Code installs under `%USERPROFILE%`, a location your user can write to by default. An install that does fail on permissions tells you which path it couldn't create or write.

*Why is PowerShell quoting `<script>` tags at me?* The install URL sent back a web page, and `iex` tried to run its HTML and CSS as PowerShell. The message might be `Missing argument in parameter list.`, `Missing expression after unary operator '--'`, or a `ParserError` with `ParseException`. The markup in the quoted text is what identifies the failure.

*Would saving the script first help?* No. With `-OutFile install.ps1` you get that same web page in a file.

*What does `System.Xml.XmlDocument` have to do with installing?* That type name in a "not recognized" error also means the response wasn't the script. `irm` returns an XML object when it can parse a response as XML, and `iex` then treats the type's name as a command. The type name stays constant across PowerShell versions and system languages while the rest of the sentence changes.

*What should I try?* If the cause is a network issue, regional routing, or a temporary disruption, rerun the original command in a few minutes, or install through WinGet, which doesn't update Claude Code by default the way a native install does:

```powershell
winget install Anthropic.ClaudeCode
claude --version
```

The second command should print something like `2.1.211 (Claude Code)`. If `claude` isn't found, retry in a new terminal window, as the current one keeps its old `PATH`.